**Q: I'm new to this and building an agent that looks at web pages. Which of the "look at the page" abilities in the browser toolset can I tune individually?**

The browser toolset, declared with `type: "browser_toolset_20260801"` in the Claude API beta Messages endpoint (POST `/v1/messages`), is made of members, and you tune a member by adding its name as a key in the optional `configs` object. The members for reading and inspecting a page include `read_page`, `get_page_text`, `find`, `read_console`, `read_network`, `screenshot` and `zoom`.

Each key accepts a matching config object or null, such as `BetaBrowserReadConsoleConfig` for `read_console` or `BetaBrowserZoomConfig` for `zoom`. You don't need to list all seven, since a member whose key is absent uses its defaults.